**Which coordinate space positions a Zoom video element**

Screen coordinates are the wrong frame of reference when laying out video in Custom UI mode of the Zoom Meeting SDK for Windows. Each element's position is a `RECT` expressed relative to the client area of the video container, the rendering surface that `CreateVideoContainer` builds inside the app's window. The partner-built Zoom plugin in the anthropics/knowledge-work-plugins repository states this rule for element layout. An app therefore computes rectangles from the container's client width and height and hands each one to the element's `SetPos` method.